**Q: What is commerce-builder?**

commerce-builder is a Claude Code plugin in Anthropic's GitHub repository anthropics/commerce-agents. It provides six skills and four commands for building a shopping agent or a merchant agent on that repository's packages. In the repository's terms, a shopping agent is one a business embeds in its app for customers, and a merchant agent is one the business's staff use to run the back office. The plugin also handles the case where an agent already exists: its skills and commands can bring that agent onto the same packages.